**Q: `@claude review` does nothing in one of our repositories. I have write access and posted it as a normal comment. What else could be wrong?**

One cause to check is that Code Review isn't turned on for that repository. In that case no **Claude Code Review** check run appears after your comment. The fix is to ask an Owner or a Claude Ship admin to add the repository.

There is an exception. If a Claude Approvals policy reads Claude's review, you can still start one even though Code Review isn't on for the repository. To do that, post a new comment that contains only the command and no other text:

```
@claude review
```